**Q: I love marking up my charts with arrows and notes, probably too much. How does the claude-tag-data-viz graphing skill have Claude decide what deserves a callout?**

The test is whether the reader needs it. The graphing skill in the claude-tag-data-viz plugin advises annotating a chart with what matters, and it gives four examples: a deploy line, a threshold, the peak, and the anomaly the user asked about. It then sets the limit in one sentence: "An annotation the reader did not need is clutter." If someone asks Claude about a spike in an error chart, marking that spike fits the advice, and adding notes on unrelated points does not. This is one of the skill's defaults, open to deviation when the data argues for it.